Months of prompt tuning tie a veterinary clinic's appointment assistant to `claude-sonnet-4-6`, with `claude-haiku-4-5-20251001` handling short replies. The clinic now wants answers to appear as they are written, and the developer fears that this forces a move to a newer model generation.

No model change is required. Streaming in the Claude Messages API, enabled with `"stream": true` and delivered as server-sent events, supports both of those models. The supported 4-series models are:

- `claude-haiku-4-5-20251001`
- `claude-sonnet-4-6`
- `claude-opus-4-5-20251101`
- `claude-opus-4-6`
- `claude-opus-4-7`
- `claude-opus-4-8`

Two of these IDs carry a date suffix: the Haiku 4.5 and Opus 4.5 entries. In the Anthropic Python SDK, the developer keeps the existing `model` value, calls `client.messages.stream(...)`, and loops over `stream.text_stream` to show text on arrival.